# Design note: how plugin dependencies constrain enable and disable in Claude Code

A Claude Code plugin can declare dependencies, which are other plugins it needs. The shell commands `claude plugin enable` and `claude plugin disable` both check those relationships, from opposite ends.

## Enabling looks at what the plugin needs

`claude plugin enable <plugin> [options]` turns on a disabled plugin, and it turns on the plugin's declared dependencies too. In the ordinary case one command is enough:

```bash
claude plugin enable formatter
```

With no `--scope` flag, the plugin is re-enabled wherever it is declared, and the output names the scope (the settings file written to) that Claude Code detected: `Successfully enabled plugin: formatter (scope: project)`. In a terminal, the line appears without `Successfully`.

Three dependency conditions make the enable fail:

1. **Missing.** A dependency isn't installed. The output gives the `claude plugin install` command for every one that is absent.
2. **Blocked.** The organization's plugin policy blocks a dependency. The output identifies it by name.
3. **Overridden.** A dependency is set to `false` at a scope with higher precedence than the target scope. The remedy is to enable the dependency at that scope, or to pass `--scope` so that the write happens there.

## Disabling looks at what needs the plugin

`claude plugin disable` fails for a plugin that is still required. When another enabled plugin depends on it, the command names those dependents, which have to be disabled first. If `formatter` depended on a plugin called `base-tools`, the working order would be:

```bash
claude plugin disable formatter
claude plugin disable base-tools
```

An organization can also be the party that requires a plugin. Disabling a synced plugin that the organization requires fails, and nothing is saved.